**Image and PDF limits in Claude Code requests**

Two separate limits apply to the images and PDFs in a Claude Code request. The first is a count limit set by the API, which restricts how many images and PDFs one request can carry. The second is a size cap that Claude Code applies itself to the combined size of those images and PDFs. Because the second limit measures total size, a session full of large screenshots reaches it after fewer images than a session with small ones.